`Marketplace '<name>' is seed-managed (<dir>)` is the error that Claude Code prints when you update a seed-managed plugin marketplace by name. A marketplace is a catalog that Claude Code installs plugins from, and a seed-managed one is a catalog that an operator pre-populated through `CLAUDE_CODE_PLUGIN_SEED_DIR`. This command triggers the message:

```shell
claude plugin marketplace update <name>
```

The update fails, and the error comes with a hint to ask your admin. In the message, `<name>` and `<dir>` are placeholders.